`claude_project_id` is the field that identifies the project in each row of a Usage and Cost Analytics API cost report grouped by project, a beta grouping for Claude Enterprise organizations with access to project tags. It joins to `project_id` in the response from Get Chat Project Usage or Get Project Usage, both part of the Claude Enterprise Analytics API. The matching entry's `project_name` holds the name. A name isn't guaranteed, since both endpoints can return a project without one.